An organization that wants to manage by API which hosts Claude may reach from Claude Tag must be a Claude Enterprise organization, because no other kind has access. The rules involved are domain entries stored in a Claude Tag Bundle. They are managed through the Claude Tag API, which is still in beta and is identified by the beta header value `experimental-claude-tag-2026-10-21`.